**No client certificates in this shop**

A recruiting firm's candidate-matching agent runs on a self-hosted Claude Managed Agents server that gets short-lived model gateway tokens through the `oauth_exchange` credential supplier. With that supplier, the server calls an assertion callback, an HTTP endpoint that you build to return a signed statement. The firm's internal services identify each other with bearer tokens, and nobody wants to issue a certificate for this one endpoint.

The setting `inference.credentials.assertion.auth` controls how the server authenticates to the callback. A client certificate uses `type: mtls` with two files:

```yaml
auth: { type: mtls, cert_file: /etc/callback/client.pem, key_file: /etc/callback/client.key }
```

A bearer token uses `type: bearer_file`, and the server reads the token from the named file:

```yaml
auth: { type: bearer_file, token_file: /etc/callback/token }
```

The recruiting firm picks the second form, places the token at that path, and restarts its servers.